`claude-opus-4-5` and `claude-opus-4-5-20251101` are two values of the `model` body parameter in the Claude Messages API (`POST /v1/messages`). Both IDs are deprecated and will reach end-of-life on January 22, 2027. Anthropic asks callers of either one to migrate to `claude-opus-5-5`. In a request body, the migration target goes in the same field:

```json
{
  "model": "claude-opus-5-5",
  "max_tokens": 1024,
  "messages": [{"role": "user", "content": "Hello, Claude"}]
}
```

More information is published at https://docs.anthropic.com/en/docs/resources/model-deprecations.